Operations staff at a veterinary clinic chain changed the environment variables of their appointment-reminder writer three times, yet the service still reaches the Claude API under an old key. Reading the code explains it: someone once passed that key directly when creating the Anthropic SDK client.

A constructor argument, whether an API key, an access token or credentials, sits at the top of the SDK's credential order and always overrides every environment variable and profile. The SDK checks these sources in turn and stops at the first that yields a credential:

1. A constructor argument.
2. `ANTHROPIC_API_KEY` or `ANTHROPIC_AUTH_TOKEN`.
3. `ANTHROPIC_PROFILE`, which names a configuration file.
4. The Workload Identity Federation variables, which exchange an identity provider's JWT for a short-lived token.
5. The active profile.

Once the developer deletes the argument, the deployment's environment decides which credential the reminder writer uses.